Ingrid administers a retailer's Claude setup on Google Cloud, in the Anthropic managed arrangement. A shopper closed their account, and Ingrid needs to remove the matching user profile. She works with gcloud credentials and is unsure which URL to call.

Delete User Profile, from the beta part of the Claude API reference, has a Google Cloud (Anthropic managed) form. The host is `claude.googleapis.com`, the path includes her project and the `global` location, and the bearer token is an access token printed by gcloud from application default credentials:

```bash
curl https://claude.googleapis.com/v1/projects/$ANTHROPIC_GOOGLE_CLOUD_PROJECT/locations/global/claudeOrganization/invoke/v1/user_profiles/$USER_PROFILE_ID \
    -X DELETE \
    -H 'anthropic-version: 2026-10-21' \
    -H "Authorization: Bearer $(gcloud auth application-default print-access-token)"
```

Ingrid sets `ANTHROPIC_GOOGLE_CLOUD_PROJECT` to her project and `USER_PROFILE_ID` to the `uprof_...` ID. Before running it, she confirms that the retailer's app has stopped sending that ID.